In one channel, requests to the data warehouse started failing with a 403, while Claude in Slack reached the same host from every other channel. Marek, the data engineer, knew a working company-wide credential existed and expected it to take over.

Claude Tag, Claude in Slack for Team and Enterprise plans, grants access at three scopes: the organization-wide Slack page, a workspace, and a single channel. When two credentials exist for the same host, the narrowest scope supplies the credential. Channel beats workspace, and workspace beats the Slack page.

There is no fallback. If the winning credential returns a 401 or 403, Claude Tag does not quietly retry with the next one. In Marek's case the channel has its own credential for that host, so Claude Tag uses it and ignores the wider one. The channel's credential is the one to check.